Lift and trail status for a ski resort appears on a React page that Claude Opus 4.6 wrote. It loads all at once with no movement, and the developer is unsure whether to request hover effects on forty trail rows or something else.

Anthropic's sample `<frontend_aesthetics>` system prompt answers both which tool to use and where to spend the effort:

```text
- Motion: Use animations for effects and micro-interactions. Prioritize CSS-only
solutions for HTML. Use Motion library for React when available. Focus on high-impact
moments: one well-orchestrated page load with staggered reveals (animation-delay)
creates more delight than scattered micro-interactions.
```

Because this page is React, the instruction points to the Motion library, provided it is available. A plain HTML version of the page would favor CSS-only animation. On placement, the snippet rates a single coordinated page load, with reveals staggered through `animation-delay`, above small effects sprinkled around. The developer puts the snippet in the system prompt.